**`/subtask` in Claude Code**

`/subtask <task>` spawns a forked subagent in Claude Code. A forked subagent is a background subagent that inherits the full conversation and works on the given task while you keep working; when it finishes, its result returns to the same conversation. For copying the conversation into a separate background session, use `/fork` instead. There is one exception: when agent view is turned off, `/subtask` isn't available, and `/fork` spawns the forked subagent in its place.

```
/subtask update the tests for the parser change
```